**Auto mode as the starting permission mode**

Auto mode, the Claude Code permission mode in which a classifier model reviews actions instead of you, is the built-in starting mode under conditions that depend on the version.

- **Claude Code v2.1.283 or later:** it is the built-in starting permission mode for interactive terminal and VS Code sessions.
- **Earlier versions:** it is the built-in starting permission mode only on Pro, Max, Ultra, and Team plans.